Among its dashboard design principles, the performance-report skill in Anthropic's marketing plugin sets four rules about which metrics appear and how. A dashboard should lead with metrics that map to business objectives, not vanity metrics. It should show trends over time rather than only point-in-time snapshots. Comparison context belongs alongside the numbers, namely the prior period, the target and a benchmark. Metrics should be grouped by funnel stage or by business question.